When Claude Opus 5.5 declines a Messages API request and the API hands it to Claude Opus 5, two sets of prices and two sets of rate limits are involved. Claude Opus 5.5's try is billed at its own prices and draws on its own limits, while Claude Opus 5's try uses Claude Opus 5's prices and limits. This per-attempt counting is how cost and rate limits work in server-side fallback, the beta feature that performs the retry.